**I'm writing a type for the validate_archive response. What are the top-level fields?**

A 200 from Validate Plugin Marketplace Archive (`POST /v1/organizations/plugin_marketplaces/validate_archive`, Plugins API for Claude Enterprise organizations) is a JSON report with nine fields:

- `type`: always `"plugin_marketplace_validation_report"`
- `valid`: boolean
- `total_plugin_count`: number, 0 when `marketplace.json` couldn't be read
- `commit_sha`: string or null; for an upload, the unverified commit recorded in the archive's comment
- `ref`: string or null; null for an uploaded archive
- `manifest_error` and `manifest_error_code`: string or null
- `plugin_errors`: array, one entry per plugin that a synchronization would skip
- `plugin_warnings`: array, one entry per plugin with warnings

The report isn't stored, so you can't retrieve it later.